# The common envelope of Zoom WebSocket events

Anthropic's knowledge-work-plugins repository on GitHub includes a partner-built Zoom plugin, a Claude plugin for planning, building and debugging Zoom integrations. One of its files, `partner-built/zoom-plugin/skills/websockets/references/events.md`, is a reference to the events available via Zoom WebSockets. It gives a sample JSON payload for each meeting event and for `recording.started` and `recording.stopped`.

According to that reference, every Zoom WebSocket event has the same outer shape:

```json
{
  "event": "event.type",
  "event_ts": 1706123456789,
  "payload": {
    "account_id": "abcD3ojkdbjfg",
    "object": {
      // Event-specific data
    }
  }
}
```

Four fields make up the envelope. The string `event` identifies the type of event, and the number `event_ts` is a Unix timestamp counted in milliseconds. Inside `payload`, the string `account_id` is the Zoom account ID, while `object` carries the data particular to the event.

Nine meeting events fill this envelope in the plugin's reference: `meeting.created`, `meeting.updated`, `meeting.deleted`, `meeting.started`, `meeting.ended`, `meeting.participant_joined`, `meeting.participant_left`, `meeting.sharing_started` and `meeting.sharing_ended`.

The deletion event shows how little `object` can hold. Triggered when a meeting is deleted, `meeting.deleted` has a sample with three fields and nothing more: `id`, `uuid` and `host_id`.

```json
{
  "event": "meeting.deleted",
  "payload": {
    "account_id": "abcD3ojkdbjfg",
    "object": {
      "id": 1234567890,
      "uuid": "abcdefgh-1234-5678-abcd-1234567890ab",
      "host_id": "xyz789"
    }
  }
}
```